One or two contracts can be read by a single agent, while a larger batch benefits from parallel readers whose findings get combined. In Claude Managed Agents (beta), an agent with dynamic workflows turned on learns where that line falls from its system prompt, for instance: "Review one or two contracts yourself, without a run." For your own domain, spell out both the work that calls for a background workflow run and the quick jobs to do directly. Cost is the reason to draw the line, since tokens are spent by every agent the run starts. This requires the `multiagent_20261001` type, which Amazon Bedrock lacks.